**Q: Once the On-Call Kit is running, how would we know whether it's any good? My manager will ask for numbers.**

Anthropic's On-Call Kit defines two levels of checking, both in `eval/replay.md`.

Per incident, every diagnosis must carry evidence links, the human cross-examines it, and within the hour the metrics either return to baseline or they don't. Per playbook, you replay held-out historical incidents and grade the results.

For numbers over time, track agreement rate, time-to-first-response and escalation rate. Re-run the replay after any substantial playbook change as well.